Rasa maintains firmware for a small line of industrial sensors, all of it written in C. She already uses Claude Code in her repository and wonders whether there is an add-on that brings real compiler-style understanding of her code into it.

The Claude plugin marketplace lists one called Clangd LSP, at claude.com/marketplace/plugins/clangd-lsp. It integrates clangd into Claude Code. Clangd is the official LLVM/Clang language server, a program that supplies code intelligence for C and C++, and the plugin's stated purpose is to provide intelligent C and C++ code assistance inside Claude Code.

To use it, Rasa installs Clangd LSP from the marketplace and makes sure clangd itself is present on her machine, since the plugin depends on that system installation.